Each morning, someone responsible for clients' ad accounts may want to see how yesterday compared with the recent average, where spend is moving without results, which campaigns stopped delivering, and where cost per result is outside range. The Whatagraph Marketing plugin, listed in the Claude marketplace, covers these points for every client's ad accounts with an item named daily-check.